`ids[]` is an optional array-of-strings query parameter on List Workspaces (`GET /v1/organizations/workspaces`), part of the Claude API's beta organization API. It narrows the response to the Workspaces with the given IDs and takes at most 100 of them. The `include_archived` and `include_default` parameters still apply, so naming an archived Workspace or the default Workspace is not enough on its own to return it. IDs of Workspaces that the caller can't list are left out.

```bash
curl -G https://api.anthropic.com/v1/organizations/workspaces \
    --data-urlencode 'ids[]=wrkspc_01AbCdEfGhJkLmNpQrStUvWx' \
    -H 'anthropic-version: 2026-10-21' \
    -H "Authorization: Bearer $ANTHROPIC_API_KEY"
```